**Comparing the Eight Tools of the LegalZoom Connector for Claude**

The Claude marketplace listing for the LegalZoom connector names eight tools without describing them individually, so the subject given for each tool below is read from its name alone. On that reading, seven of the eight fall into two groups.

| Tool | Group | Subject suggested by the name |
|---|---|---|
| `check-attorney-consultation-entitlements` | Looking up | Consultation entitlements |
| `get_consultation_topics` | Looking up | Consultation topics |
| `get_valid_locations` | Looking up | Valid locations |
| `get_attorney_availability` | Looking up | Attorney availability |
| `request_attorney_review` | Attorney review | Requesting a review |
| `prepare_document_upload` | Attorney review | Preparing a document upload |
| `attach_document_to_attorney_review` | Attorney review | Attaching a document to the review |
| `add-bap-to-cart` | Neither group | Adding an item to a cart |

The verbs separate the two groups. Each of the four tools in the first group begins with "check" or "get", and together they concern what a user is entitled to, which topics and locations are valid choices, and when attorneys are available. The three tools in the second group begin with "request", "prepare" and "attach", and they concern an attorney review and the document that goes with it.

Spelling also differs across the set. Six names join their words with underscores, while two use hyphens: `check-attorney-consultation-entitlements` and `add-bap-to-cart`. The listing leaves the "bap" in `add-bap-to-cart` unexplained.